**Q: I keep seeing something called "Databases on AWS" mentioned for Claude. What is it actually for?**

Databases on AWS is a plugin listed in the Claude plugin marketplace on claude.com, at claude.com/marketplace/plugins/databases-on-aws. Its listing describes it as "Expert database guidance for the AWS database portfolio." The listing names four kinds of work that the plugin is meant to help with: designing schemas, executing queries, handling migrations, and choosing the right database for your workload. That last item means the stated scope goes beyond operating a database you already have and extends to deciding which AWS database suits a given job. The listing page offers an "Add to Claude" button.